**Scope of the Developer role compared with Admin (Claude Console, Claude Platform on AWS)**

Developer is the narrower of the two Claude Console roles on Claude Platform on AWS: it grants read access to usage, cost, and rate limit information. Admin, the other role, opens all Console pages and settings that are available for Claude Platform on AWS. The role alone does not settle everything. On pages such as **Workspaces**, **Agents**, and **Credential vaults**, the principal's IAM policies determine what can be viewed and managed, whichever role was selected.